**Q: I made a plugin Required for our Claude organization, and it comes with a connector. Why don't members have that connector?**

Setting a plugin's availability doesn't add the connectors bundled with it. In a Claude Team or Enterprise organization, a plugin set to **Installed by default** or **Required** is installed for members, but a connector it includes needs two more steps:

1. An Owner adds that connector in **Organization settings > Connectors**.
2. Members then connect it with their own account.

Even **Required**, which keeps the plugin always on, doesn't perform either step. When you roll out a plugin that includes a connector, plan for an Owner to add it and tell members they have to connect it themselves.